**Tidying up first, switching off second**

The developer behind a furniture-assembly help app has two chores on his list: switch off the security-status page his organization uses in claude.ai, and remove several outdated entries from it. He figures that the first chore takes care of the second.

It does not. The entries are Security posture attestations, records of how the organization stands on security controls. If Security posture is turned off, or is not available to the organization, Anthropic keeps both the fields (value, dates, account) and the comments (saved written answers). Throughout that time, nobody can see attestations or comments on the Security posture page, and nobody can clear them there.

The order of his chores therefore matters. He should read and clear the outdated attestations while Security posture is still turned on, and turn it off afterward.